**One of my colleagues swears she barely uploads anything to Claude, but her unified "files uploaded" number is high. I assumed it only counted attachments. What else goes in there?**

Despite its name, it counts more than attachments. In the Claude Enterprise List User Activity response (`GET /v1/organizations/analytics/users`), `chat_cowork_unified_metrics.chat.distinct_files_uploaded_count` is the number of distinct files linked to the user while Chat and Cowork unified, meaning Cowork's features inside claude.ai chat, was on. Her uploads are included, and so are images that Claude's tools return while it works. It also often includes files Claude delivers to her in Chat, which sets it apart from `chat_metrics.distinct_files_uploaded_count`. Long text pasted into Chat usually counts as one file as well.